`Anthropic\Vertex\Client` (PHP) and `Anthropic::VertexClient` (Ruby) are the Anthropic SDK clients for Claude Models on Google Cloud (Google managed), which Google operates as part of Agent Platform. In both languages the SDK is installed together with a Google auth package. PHP does it in one Composer command:

```bash
composer require anthropic-ai/sdk google/auth
```

Ruby does it with two `bundle add` commands:

```bash
bundle add anthropic
bundle add googleauth
```